**I'm curious how Bito ended up on Claude when there are so many models out there. Did they give a reason?**

They did. Bito, which makes AI agents for developers, evaluated various AI models before selecting Claude. CEO Amar Goel explained the decision in Anthropic's case study on the company: "We chose Claude for its superior understanding of complex technical queries and safe handling of sensitive data. Its ability to understand and generate executable code set it apart from other LLMs." Those are Goel's own assessments, and they cover three points: grasp of hard technical questions, handling of sensitive data, and work with executable code compared with other large language models.